**Q: I'm pinned to 0.1.50 of the Claude Agent SDK for Python and can't find a way to fork or delete a session. What would upgrading one version get me?**

Those functions arrived in the very next release. Version 0.1.51 of the Claude Agent SDK for Python added `fork_session()` and `delete_session()`, together with offset-based pagination for session listing.

Two other additions in 0.1.51 may be useful. The `task_budget` option was added for token budget management. `SystemPromptFile` added support for the `--system-prompt-file` CLI flag. If your sessions spawn subagents, consider going further: version 0.1.60 changed `delete_session()` so that it also removed the sibling subagent transcript directory alongside the session file.